Some requests from a party-rental company's agent to release a tent from stock get turned down. The developer's draft answers each refusal with a made-up result reading "not permitted".

Claude Managed Agents doesn't call for that reply. A custom tool is a function the client runs, and each `agent.custom_tool_use` event carries an `evaluated_permission`. A call can be refused in two ways. If the permission is already deny, the client sends nothing, because the server answers the call itself. If it is `"ask"` and the person declines, the TypeScript client sends a denial:

```typescript
await client.beta.sessions.events.send(session.id, {
  events: [
    { type: "user.tool_confirmation", tool_use_id: event.id, result: "deny" },
  ],
});
```

In neither case does the client run the stock function, and in neither case does it send a `user.custom_tool_result`.